"How CodeRabbit, Power Digital, and ThoughtSpot scale with Snowflake and Vercel on Claude Marketplace" is an article that Anthropic published on September 23, 2026. It describes three customers that put part of an existing Anthropic commitment toward partner software. CodeRabbit expanded its Vercel plan through Claude Marketplace, while Power Digital and ThoughtSpot expanded their Snowflake capacity. The article is filed in the Enterprise category, under the Claude Platform product.